An operations lead at a small software company hears from a colleague that the platform where their team tracks controls and policies can now be reached from Claude. She wants to know where to find it and how to set it up.

The platform is Drata, and it appears as a plugin in the Claude marketplace at claude.com/marketplace/plugins/drata. The listing carries the tagline "Agentic Trust Management on demand." To add it, she opens that page and selects "Add to Claude", which opens in a new tab. The same page describes Drata's MCP (Model Context Protocol) server and names its 24 tools, such as Drata_listPolicies and Drata_createControl, so she can see what is offered before adding the plugin.